**Giving Claude its task on the command line in GitLab CI/CD**

A pipeline job has to state its task to Claude Code as part of the command that it executes. With Claude Code for GitLab CI/CD, currently in beta, you write the instruction as a quoted string directly in the job definition. A job that should review a merge request could contain:

```yaml
script:
  - claude -p "Review this MR"
```

The flag that carries these inline instructions is `-p`.